**I registered our GitHub repo as a plugin marketplace and the sync went through. I thought Claude Tag would start using those plugins automatically, but it isn't. What did I miss?**

Syncing a marketplace doesn't put its plugins in a bundle. A plugin isn't in a bundle until you add it. At `claude.ai/admin-settings/claude-tag`, open the bundle from the **Bundles** tab under **Claude's access**, select **Add**, then **Plugin**, and pick each plugin from your marketplace. Those plugins then apply wherever the bundle applies.

To confirm, look at the bundle's **What's in it** table. Each plugin you added has a row of type **Plugin**, and a repository you added has a row of type **Repository**.